**Q: Our third shift runs past midnight. Which date does the claude-for-manufacturing pulse day record put on that output?**

It depends on your site's day-boundary rule, the convention for where one production day ends and the next begins. In the pulse day record, which the `morning-plant-pulse` skill writes per site per day, `production_day` is the production day under that rule, taken from `## Plant context`. It is not the calendar day on which the run happened.

The record also has a required string, `day_boundary`, that states the convention used. The contract's example for this field is "day starts 07:00; third shift belongs to the day it started". Under that convention, third-shift output counts toward the day the shift began.